**Building a full endpoint from a project ID and a workspace ID**

With project `my-project-id` and workspace `wrkspc_01AbCdEf23GhIj` in hand, a Messages API call routed through Google Cloud goes to this address:

```text
https://claude.googleapis.com/v1/projects/my-project-id/locations/global/workspaces/wrkspc_01AbCdEf23GhIj/invoke/v1/messages
```

The address has two halves. The tail, `/v1/messages`, is the Claude API path. The part up to and including `/invoke` names the project, the location (`global`) and the workspace, and it is the base URL under which Claude Models on Google Cloud (Anthropic managed) serves Claude API endpoints.